The Tier 2 evaluation in the Claude for Manufacturing plugin's access ladder, which assesses a community MCP server before it is wired in, begins with provenance and cost. It records the publisher, the maintainer and when the server last changed, because "a stale community server is a fork you will own." It then records the licence along with what the server depends on, since a free MCP that needs a paid commercial driver, such as a JDBC licence or a vendor SDK, is not free.